# Academy Enrollments in the Claude API

An organization that uses the Claude API can read how its members are progressing through Claude Academy courses. The unit of that information is the Academy Enrollment, which the API represents as an `AcademyEnrollment` object. One such object is one member's record in one Claude Academy course, so it always pairs a single person with a single course.

Enrollments are retrieved through the List Academy Enrollments endpoint, which belongs to the organization part of the API:

```
GET /v1/organizations/academy/enrollments
```

The call lists the Academy Enrollments of the organization's members. Each enrollment in the list shows a member's progress in one Claude Academy course. Because a record covers exactly one member and one course, a member's activity in two different courses is described by two enrollments, and two members in the same course are likewise described separately.

The API reference also defines a type for the state of an enrollment, named `AcademyEnrollmentStatus`. It is a union, meaning that a value of the type takes one of several alternative forms. There are four of them:

- `AcademyEnrollmentEnrolledStatus`, for enrolled
- `AcademyEnrollmentInProgressStatus`, for in progress
- `AcademyEnrollmentCompletedStatus`, for completed
- `AcademyEnrollmentWithdrawnStatus`, for withdrawn

Taken together, the path identifies the collection to read, the `AcademyEnrollment` object is the record for one member in one course, and `AcademyEnrollmentStatus` names the four states that the API distinguishes.